The dot. plugin turns a short request into a review page. According to its listing in the Claude marketplace, a user who tells Claude "add dot. feedback to my artifact" gets back a shareable review link that Claude creates. People who open that link can click anywhere on the page and leave pinned comments, meaning remarks attached to the spot they clicked. The listing says anyone with the link can comment this way.